If a managed-agent session already has a running Modal Sandbox, Anthropic's Modal self-hosted sandbox demo keeps using it instead of creating a second one. The same step that hands queued work items to Sandboxes also passes over any item with the wrong environment or a malformed ID. Both behaviours, the reuse of a live Sandbox and the skipping of bad work items, belong to `modal_sandbox_webhook.py`, the demo's webhook app in the claude-quickstarts repository.